**Q: Stripe's engineers could just install Claude Code themselves from day one, right? It's a command-line tool.**

No. According to Anthropic's customer case study on Stripe, security concerns initially blocked deployment of Claude Code. Stripe needed a CLI-native coding assistant, meaning one built for the command-line interface, but it also had to meet enterprise security requirements, so engineers couldn't simply install whatever they wanted. The case study names two related worries: supply chain attacks are a real concern, and random JavaScript packages on corporate laptops posed unacceptable risk. Stripe got past the block by collaborating with Anthropic on a signed enterprise binary of Claude Code that could be deployed safely across the organization.